`values.yaml` and the name `mcp-tunnel` are what Helm commands use, unless a step says otherwise, when a Claude Enterprise MCP tunnel's domain or ID is corrected. Docker Compose commands run in the install's deployment directory. An install with another name puts that name in place of `mcp-tunnel` in every step and command, including in related procedures. Argo CD and `kubectl apply` installs, Kustomize among them, follow the Helm instructions wherever their tool has none of its own.